**Q: I just installed `@anthropic-ai/sdk` in my Node project and I'm stuck at line one. What do I import, and how do I get an object that I can send requests with?**

Import the package's default export, which is the client class of the Anthropic SDK for TypeScript, and create an instance of it with `new`:

```js
import Anthropic from '@anthropic-ai/sdk';

const client = new Anthropic({
  apiKey: process.env['ANTHROPIC_API_KEY'],
});
```

Because `Anthropic` is the default export, the import is written without curly braces. The constructor takes an options object, and here its `apiKey` field reads your key from the `ANTHROPIC_API_KEY` environment variable. That value is also the default, so the line can be omitted when the variable is set. The resulting `client` is what you call the Claude API through, for example with `client.messages.create`.